**Critical Principle 2 of report assembly**

Critical Principle 2 in the Task 5 reference of Anthropic's initiating-coverage skill (anthropics/financial-services repository) tells Claude to create the report programmatically with its DOCX and XLSX skills. Manual copy/paste, or describing what should be done, is ruled out. The DOCX skill converts the Task 1 markdown research to Word, inserts Task 4 chart images, creates tables, formats text, headers, footers and page numbers, and adds hyperlinks. The XLSX skill extracts tables from the Task 2 financial model, reads the Task 3 valuation tabs and pulls Task 1 historical financials.